A game studio has an agent that edits dialogue scripts, and the developer wants the place where it runs to be described in Terraform with network access kept narrow. Nothing in the job calls for outside hosts yet.

In Claude Managed Agents this is a cloud environment, and the beta Anthropic Terraform provider manages it with `anthropic_beta_environment`. Limited networking is written as nested maps keyed by type:

```hcl
resource "anthropic_beta_environment" "dev" {
  name   = "my-dev-env"
  config = { cloud = { networking = { limited = {} } } }
}
```

The empty `limited` map suits this job. Three settings can be added: `allowed_hosts`, `allow_package_managers` and `allow_mcp_servers`. Each goes in only when the work requires it, so the studio would add `allow_package_managers` if the job later needed package managers and would leave the other two out.